# Troubleshooting: Nonconforming `resource` Values in MCP Authorization

These entries apply to Model Context Protocol (MCP) clients on HTTP-based transports under authorization specification version 2026-07-28. The `resource` parameter (RFC 8707) names the MCP server for which a token is requested, and its value MUST be that server's canonical URI.

**The value is a bare hostname.**
A setting such as `mcp.example.com` lacks a scheme and is not a valid canonical URI. Change it to `https://mcp.example.com`.

**The value ends in `#` and some text.**
`https://mcp.example.com#fragment` contains a fragment, which makes it invalid. Strip the fragment.

**A port or path was removed as a precaution.**
Neither makes the URI invalid. `https://mcp.example.com:8443` and `https://mcp.example.com/mcp` are both valid. A longer path such as `https://mcp.example.com/server/mcp` is valid when the path is necessary to identify an individual MCP server.

**Some requests use `https://mcp.example.com/` and others use `https://mcp.example.com`.**
Each is technically a valid absolute URI according to RFC 3986, so neither is malformed. For better interoperability, implementations SHOULD settle consistently on the version without the trailing slash. Keep the slash only where it is semantically significant for the specific resource.

**The client omits `resource` for an authorization server that does not support it.**
This logic is a defect. The MCP requirement is unconditional: clients MUST send the parameter whether or not the authorization server (the component that issues access tokens) supports it. Delete the condition.

**The parameter appears in the browser redirect but not in the code exchange.**
It MUST be included in both the authorization request and the token request. Add it to the token request.